Redeeming a fallback credit from sandbox code is one sign that a project is exposed. Saving vault credentials or changing memory stores through API calls is another, as is creating or updating a deployment, environment, session, or agent from inside the sandbox. So is hosting a self-hosted worker there, or authenticating with a key or token owned by a different Claude organization. Each is an example of where the Claude API restrictions on Claude Managed Agents (beta) cloud sandboxes with `limited` networking matter, because the API rejects some calls from such sandboxes.